**I want Claude to click through two things: an old desktop accounting program and a supplier's website. Which tool handles which?** *Still new to agents, so sorry if this is basic.*

Claude has a separate tool for each job. The computer use tool controls desktop computer environments with the Messages API, which makes it the match for the accounting program. The browser use tool lets Claude navigate, read, and interact with webpages, so it fits the supplier's site.

One detail matters when you plan the website part: the browser use tool works in a browser that you, the developer, run. A quick way to choose is to look at the target. A desktop environment points to computer use, and a webpage points to browser use.